# Staff outside IT and the use of Claude at Syracuse University

When Syracuse University licensed Claude for its whole community in October 2025, staff were included alongside students and faculty. Anthropic's case study of the rollout recorded several accounts of staff doing work faster or doing work that they had previously depended on others to do.

The first account involves Claude Code, Anthropic's coding tool, which both developers and non-developers at Syracuse took up immediately upon release. A classroom development specialist who had no Python experience used it to prototype control system software. Andrew Joncas, Assistant Vice President of Enterprise Data and AI, recalled, "I went by the conference room, and the monitor outside said 'Claude Code session on writing Extron control system software.'" He added, "It had been one week."

A second account concerns time. A budget planning officer told Ryan Elstad, Senior Director and Architect for the Data and AI team, that Claude had reduced hours of work to minutes. Elstad asked, "So did you go home early?" The officer replied, "No, I got more work done."

Independence from a technical team is the subject of the third. "I can now make my vision happen," said another staff member, who meant being able to convey an idea directly instead of waiting for IT to implement it.

Jeff Rubin, Senior Vice President and Chief Digital Officer, described the university's aim in terms of skill. "AI is going to be a life skill," he said, and "AI isn't just a tool we hand our community, it's a skill we teach them to use well."